When only one repository in a GitHub organization should reach the Claude API through Workload Identity Federation, the federation rule has to exclude the others. GitHub Actions tokens carry the owner and repository in their `sub` claim, for example `repo:your-org/your-repo:ref:refs/heads/main`. Naming both in the rule limits matches to that repository, and the setting is `subject_prefix: "repo:your-org/your-repo:*"` inside `match`.